**Dropping to low effort for a routine follow-up in Python**

Suppose a conversation with Claude Opus 5.6 ran at `high` effort, and the next request only asks for a one-sentence summary. In the Python SDK, append an effort-only system message and then the follow-up to the earlier turns, here called `history`, and leave the top-level `output_config` at `high`.

```python
messages = history + [
    {"role": "system", "content": [], "output_config": {"effort": "low"}},
    {"role": "user", "content": "Summarize the plan in one sentence."},
]

response = anthropic.Anthropic().beta.messages.create(
    model="claude-opus-5-6",
    max_tokens=4096,
    output_config={"effort": "high"},
    messages=messages,
    betas=["mid-conversation-output-config-2026-07-01"],
)
```

The summary is written at `low`. The Claude API beta behind this pattern is per-message effort.